An error event is how the Claude API reports an error after a stream has started. At that point the API has already returned HTTP 200 for the request, so the error is sent inside the stream as an event. The Claude API SDK doesn't retry the request when this happens. A request that fails before the stream starts is a different case and produces the normal SDK errors by code, status or connection.